Three parts of a request become fixed once a thinking block follows them in a Claude Opus 5.6 conversation: the system prompt, the tool definitions, and the messages that come earlier. In the SDKs these fields are `system` (Ruby `system_`, C# and Go `System`) and `tools` (C# and Go `Tools`). Resending the thinking block after altering any of them yields, by default, a "bound to a different conversation" 400 error. The Claude API mechanism responsible is the prefix check, and it is why history on this model may only grow at the end.